**I'm on the Free plan and never touched any settings. I think Claude's memory is already on for me. Correct?**

Yes. Claude's memory is on by default for four plans: Free, Pro, Max, and Ultra. Users on those plans don't need to switch it on. The default is different on Team and Enterprise plans, where admins control availability and memory is off for individual users until they turn it on. Even with the default in place, topics such as health or beliefs stay out unless you turn on "Include sensitive topics in memory". You can review, edit, or delete what Claude remembers under Topics in Settings > Your Claude.